# Worked Example: Building and Editing a Request Union in Go

Some Claude API request values can take one of several shapes. The Anthropic Go SDK models such a value, called a union, as a struct that has one field per variant, each with a name beginning with `Of`. This example builds one, then shows how to inspect and edit a union.

**Step 1: select a variant.** A tool definition is a union. To supply the bash tool, fill in its field and leave the others alone:

```go
tools := []anthropic.ToolUnionParam{{
	OfBashTool20250124: &anthropic.ToolBash20250124Param{
		Type: "bash_20250124",
		Name: "bash",
	},
}}
```

No more than one `Of` field may be non-zero, and the SDK serializes that field.

**Step 2: find out which variant is set.** Consider an illustrative union with two variants:

```go
type AnimalUnionParam struct {
	OfCat *Cat `json:",omitzero,inline"`
	OfDog *Dog `json:",omitzero,inline"`
}

animal := AnimalUnionParam{
	OfCat: &Cat{
		Name: "Whiskers",
		Owner: PersonParam{
			Address: AddressParam{Street: "3333 Coyote Hill Rd", ZipCode: 0},
		},
	},
}
```

Both fields are tagged `omitzero`. Passing one to `param.IsOmitted()` checks whether it is set, and the same function confirms the presence of any other `omitzero` request field.

**Step 3: change a nested value.** Methods on the union struct reach its subproperties. Each one hands back a pointer to the value when that value is present, so test for `nil` and then write through the pointer:

```go
if address := animal.GetOwner().GetAddress(); address != nil {
	address.ZipCode = 94304
}
```

The cat's owner now has the ZIP code 94304, and the code made the change without naming `OfCat`.